Who starts the conversation is one of the main differences between two Anthropic apps. In the Claude app, the person opens a chat and works together with Claude. A person who would rather get a short daily brief on the most important email and calendar items, have connected apps watched through the day, and hear about whatever needs their attention is better served by Claude Duet, the proactive agent in research preview.